**Domain restricted sharing and CMEK on Google Cloud KMS**

Domain restricted sharing is an organization policy that blocks the grant to Anthropic's service account. While it does so, a Google Cloud KMS key fails verification as a customer-managed encryption key (CMEK) with Anthropic. The fix is to add an exception. You can inspect the grant with this command:

```bash
gcloud kms keys get-iam-policy <your-key-name> \
  --project=<your-project-id> \
  --location=<region> \
  --keyring=<your-keyring-name>
```